# Design Note: Using MCP in an AI-Powered IDE

**Decision.** The IDE will reach external data sources and tools through the Model Context Protocol (MCP), version 2026-07-28.

**Rationale.** MCP is an open protocol that gives LLM applications a standardized way to connect models with the context they need. An AI-powered IDE is one of its use cases, alongside enhanced chat interfaces and custom AI workflows. The idea resembles the Language Server Protocol, from which MCP takes some inspiration. Where that protocol standardizes adding programming language support across an ecosystem of development tools, MCP standardizes integrating additional context and tools into the ecosystem of AI applications.

**What servers can provide.** An MCP server is a service providing context and capabilities, and it offers any of three features:

- Tools are functions that the AI model executes.
- Resources are context and data, usable by the user or by the AI model.
- Prompts are templated messages and workflows intended for users.

**Utilities to account for.** Beyond those features, the specification includes pagination, caching, subscriptions, completion, progress tracking, cancellation and error reporting as additional utilities.

**Optional extension under consideration.** Skills over MCP supplies rich, structured instructions for agent workflows, which are discovered and consumed through MCP. Like every MCP extension it is opt-in, so it requires explicit support from the server and from the client, meaning the connector inside the IDE.